**Writing a bug ticket about one bad step in an agent run. Can the link land on that step instead of the top of the session?**

It can. Take the URL of the Claude Managed Agents (beta) session in the Claude Console and append this query string, replacing the placeholder with the event's ID:

```
?event={event_id}
```

The session viewer then opens at that specific event. Whoever follows the link has to be a Developer or Admin, as those are the roles that can access the viewer.

For moving around once you are inside, use the timeline minimap, the zoomable overview of the session's activity over time. Selecting one of its marks jumps to the event that the mark represents.